**When a tiny allowance backfires**

A recipe site uses a Claude API agent to adapt dishes for dietary preferences. Hoping to save money, the developer keeps shrinking the token allowance shown to the model. At a very small value the replies begin to look like refusals, and at an even smaller one the request is rejected.

Both symptoms match the limits of task budgets, the advisory allowance that the model sees and paces itself against. The feature is in beta, has a streaming requirement and is not available on every current Claude model. Budgets below the documented floor are rejected. Very tight budgets can also produce refusal-like behavior.

The developer should look up the documented floor and stay at or above it. For a sound starting value, she can measure per-task token spend without a budget, begin at the 99th percentile, and test downward gradually while checking whether the recipes still come out complete.